**Code review: choosing the Batch API price set for Claude Haiku 5.5 (Python)**

The function under review picks the Batch API prices, in USD per million tokens (MTok), for one Claude Haiku 5.5 request. The Batch API processes requests asynchronously at a 50 percent discount.

```python
def haiku_55_batch_prices(uncached, cache_reads, cache_writes):
    if uncached >= 100_000:
        return {"input": 0.25, "output": 1.25}
    return {"input": 0.05, "output": 0.25}
```

**The prices are right.** Batch pricing for Claude Haiku 5.5 has two sets: $0.05 input and $0.25 output per MTok for prompts up to 100,000 tokens, and $0.25 input and $1.25 output per MTok for longer prompts.

**The length is wrong.** The function tests only uncached tokens, but prompt length is the total of all input tokens, with cache reads and cache writes included. A request with 30,000 uncached tokens and 90,000 tokens read from cache has a 120,000-token prompt. It pays the higher prices even though three quarters of it was a cache hit.

**The boundary is off by one.** The higher set begins over 100,000 tokens, so a prompt of exactly 100,000 tokens stays in the lower set.

```python
def haiku_55_batch_prices(uncached, cache_reads, cache_writes):
    prompt_length = uncached + cache_reads + cache_writes
    if prompt_length > 100_000:
        return {"input": 0.25, "output": 1.25}
    return {"input": 0.05, "output": 0.25}
```

**A note for callers.** Call this function once per request, never on a total for a whole batch or conversation. Claude Haiku 5.5 requests are priced individually, and a long request does not change the prices at which earlier requests were billed. The function returns only input and output prices, so cache reads and writes still need their own rates in the final estimate.